An action, a deliverable and a set of key constraints can all fit into a single opening sentence of a prompt for Claude. Take generating as the action, a meal plan as the deliverable, and three constraints: one day, an athlete, and dietary restrictions that must be met. Claude Academy's "Building with the Claude API" course packs these into the line "Generate a one-day meal plan for an athlete that meets their dietary restrictions."